Mei is building a dashboard of Zoom usage figures for her operations team. Earlier she worked with meeting permissions such as `meeting:read:poll`, which end without any suffix, and she assumes the usage data follows the same habit.

It does not, according to the granular scopes reference (`granular-scopes.md`) in the partner-built Zoom plugin for Claude. That file lists the OAuth scopes, or permission strings, for each Zoom endpoint. Every endpoint in its Zoom Meeting Reports table uses a read scope shaped as `report:read:<resource>`, where the last part names the data. Each is listed only with `:admin` or `:master` on the end, and no unsuffixed form appears. Telephone reports show the pattern:

```
report:read:telephone:admin
report:read:telephone:master
```

Whichever report Mei adds to the dashboard, she chooses between those two endings.